The `messages` array needs careful handling on Claude Mythos 5.2 when application code builds it directly. Return all `thinking` blocks unmodified on each turn, and don't filter out the empty ones. Add new turns at the end and leave earlier turns alone; this append-only approach keeps the prompt cache warm as well. Editing earlier turns invalidates thinking blocks, so test such code against `claude-mythos-5-2` and resolve each `prefix_binding_mismatch` entry that appears.